**Q: Mem0 with Claude: can memories be tied to one agent rather than one user?**

Yes. The Mem0 listing on the Claude marketplace states that "Memories are scoped per user, agent, or session." Scope here means the unit that a memory is attached to, and the agent is one of the three units named, next to the user and the session. Mem0 is a plugin that gives a Claude agent persistent memory across sessions, holding things such as user preferences, project context and conversation history, and the listing gives those three scopes for the memories it stores.